**Q: Half my day is copying query results from a database console in my browser and pasting them into Claude Code. There must be a better way?**

Connect that system as an MCP server. MCP is the extension that connects Claude Code to external services and tools, and it is the feature to choose when a task needs external data or external actions. Querying your database is one example, and posting to Slack or controlling a browser are others. Repeatedly copying data from a browser tab Claude can't see is the trigger for adding an MCP server, so your situation matches it directly.